After the closing test of a cheaper Claude setup missed its bar, an engineer on a grant-application drafting tool opened the failed outputs and began sketching prompt tweaks that would fix exactly those. His plan was to iterate against the same results until the test turned green.

That plan is a known pitfall at the end of an eval-driven cost-reduction search. The closing test is the joint confirm, which checks the chosen configuration against its gates, the conditions required for shipping. When the joint confirm fails, its data is not to be used for another round of searching.

What the engineer does is write an honest report of the best gated configuration, the best setup that passed its gates during the search. For the grant tool, the report says that the combined setup failed the confirm and names the configuration that held up. Shipping follows only a confirm that passes.